**Extended thinking on Claude 4.5 and earlier models**

The Claude 4.5 models (Claude Haiku 4.5, Claude Sonnet 4.5 and Claude Opus 4.5) and earlier models do not support adaptive thinking, the mode in which Claude decides for itself how much to reason. On these models, extended thinking is enabled with a manual token budget. Python code for Amazon Bedrock sets `type` to `enabled` and passes the budget in `budget_tokens`:

```python
additional_model_fields["thinking"] = {
    "type": "enabled",
    "budget_tokens": thinking_budget
}
```